A consultant maintaining a Claude add-on for a client notices that the same API field table appears twice: once in the main instruction file and once in a separate documentation file. She has to decide which copy to delete.

The skill-creator skill in Anthropic's financial-services repository says information should live in either `SKILL.md` (a skill's main instruction file) or references files (documentation in `references/`, loaded as needed), not both. It prefers references files for detailed information unless that information is truly core to the skill. `SKILL.md` keeps only essential procedural instructions and workflow guidance, while detailed reference material, schemas and examples move to references files, which keeps them discoverable without hogging the context window. Her field table is detailed reference material, so she removes it from `SKILL.md` and keeps the copy in a file such as `references/api_docs.md`.